The fallback to `initialize`, the handshake that legacy Model Context Protocol (MCP) versions require, MUST NOT be keyed to one specific error code. This rule in the stdio transport of specification 2026-07-28 covers clients that probe a server with `server/discover`. Legacy servers answer unknown requests that arrive before `initialize` with implementation-defined errors, and some do not answer at all, so no single code identifies them.